**Reference Briefing: The MyChatBot Connector's Tools**

The MyChatBot connector lets Claude build and run a business's MyChatBot AI sales agent. Its page in the Claude marketplace names the tools that it provides, which are grouped here by area.

**Setup and knowledge.** This group holds `build_assistant`, `create_faq_knowledge_base`, `create_product_feed_integration`, `create_products_integration` and `create_website_widget`. The last of these adds a chat widget to the business's website.

**Messaging channels.** Telegram, WhatsApp and Instagram are each connected with one link, and each has a tool of its own:

- `get_channel_setup_link_telegram`
- `get_channel_setup_link_whatsapp`
- `get_channel_setup_link_instagram`

**Order taking.** The two tools are `enable_order_taking` and `disable_order_taking`. MyChatBot's listing says that when order taking is on, the agent gathers what it needs (name, phone, delivery address) and records the order during the conversation, so the customer is not handed to a human.

**Outreach.** Three tools share a prefix: `immediate_outreach_create`, `immediate_outreach_preview_audience` and `immediate_outreach_update_status`.

**Get tools.** Besides the channel link tools, the connector has these seven:

- `get_chat`
- `get_chat_messages`
- `get_client`
- `get_follow_up`
- `get_integration`
- `get_order_stats`
- `get_usage_summary`

**List tools.** The four are `list_assistants`, `list_channels`, `list_chats` and `list_clients`.